**Starting voice mode on the web and Claude Desktop**

Voice mode, Claude's spoken conversation feature, is turned on from the chat window on the web and in Claude Desktop. After logging in and starting a new chat, select the sound wave symbol in the lower right corner. Whatever is said then fills the chat input automatically, and Claude responds once the prompt is finished. Voice mode stays on until the user clicks the "Stop" button, which is also in the lower right corner of the chat window.